**Q: I'm building a Linux bot on the Zoom Video SDK, and I want it to join a session and play a recorded clip for everyone. Is that what "injection" is for, or is it only for media the bot generates itself?**

It covers both cases. The partner-built Zoom plugin for Claude, in Anthropic's knowledge-work-plugins repository on GitHub, has a Video SDK example for Linux titled "Virtual Audio/Video (Injection)". Injection there means that a bot participant puts media into the session. The example names two situations that call for it: a bot that plays a pre-recorded clip into the session, and a bot that generates audio/video programmatically. Your recorded clip matches the first situation, so injection is the pattern the plugin recommends for it.